Google Cloud's native billing capabilities can be applied to tracking and controlling Claude spend. Per-project billing lets an organization host a dedicated project for Claude Code as a clean way to follow costs. Billing budgets and alerts send notifications as actual spend crosses thresholds the organization defines. Spend caps, listed as Preview in Anthropic's October 27, 2026 article, enforce a service-level budget and can be lifted manually. BigQuery exports allow Claude spend to be analyzed alongside the rest of an organization's cloud costs.